**Claude Code installed, but `claude` isn't found**

Typing `claude` and getting `command not found` or `not recognized`, even though the Claude Code installation succeeded, points to PATH, the list of directories your shell searches for programs. The folder that holds the program is missing from that list. Which folder depends on the platform: the installer writes the Windows executable to `%USERPROFILE%\.local\bin\claude.exe`, while on macOS and Linux it puts the program at `~/.local/bin/claude`.